Daloopa and S&P Global are the two connections to set up before asking Claude to draft an investment memo. Daloopa supplies SEC filings and fundamental data, while S&P Global supplies market intelligence and competitor analysis. Both are linked through connectors, the feature that gives Claude access to financial data providers. The workflow uses capabilities available to Claude Enterprise customers, and these connectors may require existing subscriptions or licenses with the underlying providers.